**What's "interleaved thinking"? Saw the term and couldn't tell how it differs from the normal kind.**

It describes when the thinking happens. Thinking on Claude Platform is Claude working through a problem before it answers. When Claude uses tools, it can also think after each tool result, and that pattern is called interleaved thinking.

Picture a debugging agent that reads a log through one tool and runs a test through another. With interleaved thinking, Claude can reason once the log comes back and again once the test output arrives, so its thinking isn't confined to the start of the task. Note that in the Messages API the thinking blocks are required when you return tool results, and you send them back unchanged.